**Seeing how much the add-ins are used and what they cost**

Three months after rolling out Claude in Excel, PowerPoint, Word, and Outlook, Anneke, the IT lead at a furniture manufacturer, gets two questions from the finance director: are people using it, and how much is being spent? Her only data so far comes from an informal staff poll.

Claude for M365, the set of Claude-powered add-ins for those four Microsoft 365 apps, gives enterprise admins observability features for this. There are three: OpenTelemetry audit, usage analytics, and spend tracking. Usage analytics speaks to the director's first question, and spend tracking speaks to the second. OpenTelemetry audit supplies an audit trail for the add-ins. Anneke can build her report to finance from usage analytics and spend tracking, and set the poll aside.